Diego, a real estate agent, was about to upload a folder exactly as Claude had handed it over. He had made a listing-description helper with **Create with Claude** in the Claude desktop app and asked for it as a folder for Anthropic's directory. Out of curiosity he opened one file and saw stand-in text where his name belonged.

That is expected when Claude exports a plugin (a package of skills, commands, and connectors) as a folder. Claude leaves placeholders, such as the person's name, to be filled in, and it may also include fields that the manifest doesn't use. So Diego unzips the download, opens the manifest at `.claude-plugin/plugin.json`, and compares it with Anthropic's guidance on writing a plugin manifest. He replaces the placeholders and looks over `README.md` as well. Only after that review does he push the folder to a public GitHub repository and submit it.